Priya was comparing AI vendors for a logistics company's internal tools, and her spreadsheet had an empty cell next to Anthropic labeled "independent standards held." She had been piecing the answer together from scattered blog posts and wanted one short list she could trust.

For commercial products such as Claude for Work and the Anthropic API, Anthropic maintains four compliance credentials:

- HIPAA-ready configuration, with a BAA available
- ISO 27001:2022 (Information Security Management)
- ISO/IEC 42001:2023 (AI Management Systems)
- SOC 2 Type I & Type II

Priya can enter those four items and note that they describe the commercial products. Consumer plans such as Claude Free, Pro and Max, and Claude Code used from accounts on those plans, are covered separately. If she wants the supporting paperwork, Anthropic's Trust Portal is where she requests copies.